A climbing-gym chain's developer wrote a bot that opens an incident when prompt screening for Claude fails and closes it when an "all clear" event arrives. The incident from Tuesday is still open, although screening resumed long ago.

The chain uses Inference hooks, the Claude Enterprise feature that consults an AI security server before Claude processes a prompt. When that server keeps failing, a circuit breaker trips, and it can later reset by itself. The Activity Feed never records that automatic recovery, in any mode, so the bot is waiting for an event that doesn't exist.

A second gap matters too. No per-request Inference hooks activities are written while the breaker is tripped; the `inference_hooks_circuit_breaker_tripped` activity, recorded when the Compliance API is enabled, stands for that whole window. To confirm recovery, she can look at **Endpoint status** on the Inference hooks settings page, remembering that the panel is best-effort.